On a developer machine where the region lives only in AWS profile configuration, a Bedrock client built with the `anthropic` Python SDK 1.x picks that region up, since 1.x honours the profile for this lookup. Passing `aws_region=`, or setting `AWS_REGION` or `AWS_DEFAULT_REGION`, takes precedence over it. When both of those sources are empty, `AnthropicBedrock` and `AsyncAnthropicBedrock` fall through to the boto3 session / `aws_profile`.